A turn that is cut short when a user comes back to an SSH remote session after quitting Claude Desktop can mean that the app replaced the Claude Code engine. Replacement happens when rejoining isn't possible, as after some app updates or a change to managed configuration: the old engine is ended, and a new one starts from the host's transcript, with finished turns displayed completely. When rejoining works, the running turn continues. Neither outcome occurs if Claude Desktop refuses to start the session.